**Q: Camera capabilities changed mid-session. Is there an event for that in the Zoom Video SDK for Web?**

There is: `far-end-camera-capability-change`. It belongs to the far end camera control group, together with the events for requesting control and responding to a request, and it fires when camera capabilities change. Its payload has two fields, neither of them optional. `userId` is a number, and `ptz` holds a value of type `PTZCameraCapability`. The events reference in the partner-built Zoom plugin for Claude shows the registration like this:

```typescript
client.on('far-end-camera-capability-change', (payload: {
  userId: number;
  ptz: PTZCameraCapability;
}) => {});
```